**`organization_installation_preference_inherited` and its companion field**

`organization_installation_preference_inherited` on a Claude Enterprise Plugins API plugin says whether the plugin's organization-wide installation value comes from its marketplace's default. The value itself is in `organization_installation_preference`. Installation settings control who can use an organization-owned plugin, and the pair is filled in for plugins the organization owns. For a member-owned plugin, one in a member's personal marketplace, both fields read `null`, so code that parses a mixed list of plugins has to accept `null` in each.